`workflow_run.phase_ended` is guaranteed for every phase that starts in a Claude Managed Agents (beta) dynamic workflow run. If a phase is still open when the run ends, its `workflow_run.phase_ended` comes before the run's `workflow_run.status_ended`. Archiving changes how a client receives them: after the session is archived, neither event arrives on the stream, and the client has to list the session's events in order to read them.